# Worked example: a claims agent on the Claude Platform

When it announced general availability of computer use, the Skills API, and the Files API, Anthropic sketched a claims agent to illustrate how the tools combine in one loop. The agent moves through four steps.

**1. Read the intake document.** The agent takes the document from the Files API, which is storage for the documents an agent reads and writes. A developer uploads a PDF or spreadsheet once and then references it by ID in later requests, so the file is not sent again.

**2. Follow the team's procedure.** A skill encodes how the team files a claim. Skills are folders of instructions, scripts, and templates, and Claude loads one only when a task calls for it.

**3. Submit the claim.** The agent completes the submission in an insurer's web portal with the browser use tool, which extends computer use (operating software from screenshots) to the web. Along with the screenshot, the agent reads the page's structure, so it acts on a particular field or button instead of a screen position. Anthropic says this targets web elements more reliably than pixels alone. The tool uses the same multi-action turns as the updated computer use tool, meaning several actions per turn.

**4. Save the confirmation.** The agent writes the confirmation back as a file. Developers can download the files an agent creates through the Files API.

Anthropic added that code execution and web search, both already generally available, fit into the same loop.